Gareth, an operations engineer, often hands Claude Code a task and walks away for coffee. He remembers glimpsing plugin suggestions now and then, but they vanished before he answered, and lately they have stopped altogether although he never turned them off.

Those were **LSP plugin recommendation** dialogs, in which Claude Code offers a code intelligence plugin for a language server already on the `PATH`. An unanswered dialog closes after 30 seconds, and Claude Code records it as ignored. That tally carries over from one session to the next. Once it reaches five, recommendations stop, with the same effect as selecting **Disable all LSP recommendations**.

Gareth can restore them by removing the `lspRecommendationDisabled` and `lspRecommendationIgnoredCount` keys from `~/.claude.json`. When he wants to postpone an offer in future, he can answer it with **Not now** or **Esc** instead of letting it time out.